A request and a response from Claude: that is the price of every mid-job report on the Claude Messages API. A test runner that prints five failures in quick succession would pay it five times if each failure were forwarded separately. Collecting everything that arrives between requests into a single `tool_result` block pays it once. This advice applies to progress updates in async tools, where an application sends further results with `status: "running"` for a slow call that hasn't finished.